**Text that no person reads may still do work**

In a Claude API pipeline that surfaces only the agent's final result, the remarks written between one tool call and the next look like pure delay, since they are output tokens with no audience. They may nonetheless serve the model, helping it stay on course through a long task. Removing them can therefore save time and lower quality together. For this reason, telling the agent to write no commentary between tool calls is treated as something to test before it is adopted.